**Q: Get Eligibility List in the Claude API: what goes in the URL, the policy name?**

Put a version ID there, not a policy name. The endpoint has one path parameter, `eligibility_list_id`, a string that identifies the version of the eligibility list you want to read. These IDs begin with `elst_`, for example:

```
GET /v1/user_profiles/eligibility_lists/elst_011CZkZEw1jJdr7oATSiWoB2
```

A value such as `efs_edc_20261119` belongs to the `policy` field of the response and is not what the path expects. An eligibility list version is the set of organizations that Anthropic has determined meet one policy's definition. The endpoint is in beta, and only platforms approved by Anthropic for this can call it.